**If I split a huge Claude IP allowlist edit into batches, are the in-between lists drafts until the last write?**

There are no drafts. Every list that you save through the IP allowlist Admin API (beta) takes effect, so your own address has to be in each one.

Batching becomes necessary above 450 changes, where each range added or removed counts as one. A larger request fails with 400 `ip_allowlist_too_many_changes`. The procedure is:

1. Read the list and pick up to 450 changes toward your target, adding new ranges before removing the ones they replace.
2. Send the full list with those changes applied.
3. Continue from the response, which has the new list and its `ip_ranges_version`, until the list matches your target.